**I assumed creating a Claude API user profile was an upsert on `reference_id`, so every worker calls create when it needs one. Bad idea?**

Yes, change that. `POST /v1/user_profiles` isn't idempotent, so each call produces a new user profile even when `reference_id` (your own ID for the end customer) matches one that already exists. Your workers are therefore piling up separate profiles for the same customer.

Create the profile once. The response is an object whose `type` is `"user_profile"` and whose `id` looks like `uprof_011CZkZCu8hGbp5mYRQgUmz9`. Write that `id` to your customer record, and have every worker or service instance look it up there when it builds a request for that customer.